"No operator human review" is one of the guarantees in Anthropic's Enterprise Frontier Safeguards (EFS). It means that neither Anthropic personnel nor cloud provider personnel access a customer's inputs and outputs. Only automated safety monitoring, the system that looks for patterns of misuse across many requests, can access that data.